**Included Client Audience** is the mapper field used when the MCP server behind a Keycloak realm for self-hosted Claude Managed Agents introspects tokens. Each client scope then gets a second **Audience** mapper with the introspection client in that field. The introspection client is a second client in the realm, configured with **Client authentication** on and **Standard Token Exchange** off. An MCP server that doesn't introspect tokens needs neither the client nor the extra mapper.